Storing tokens and refreshing them each need their own setup when self-hosted Claude Managed Agents works with an OAuth-protected Model Context Protocol (MCP) server. Refreshing needs the token endpoint allowed by exact hostname in `mcp.allowed_hostnames`, or the agent is cut off once its access token expires. Storing needs a secret manager or an encryption key, which Kubernetes and Docker Compose installs set, and with neither the server turns the credential away. The tokens themselves go in a vault credential called `mcp_oauth`.